**Deprecation of a Stable MCP extension**

Deprecation is how a Stable Model Context Protocol extension, one that is released and maintained outside the core specification, begins its end under SEP-3392 (created 2026-09-25). It takes an Extensions Track SEP, which carries the requirements, minimum window and Tier 1 SDK obligations that SEP-2596 sets for a core feature. While deprecated, the extension stays under `specification/stable/`. It moves to `specification/archived/` when it is removed.